**`past_chat_search_enabled` update (Compliance API)**

`past_chat_search_enabled` is an entry type in the `updates` array of a `claude_user_settings_updated` activity from the Claude Compliance API (`GET /v1/compliance/activities`). It records a change to the user's own past-chat search setting, which lets Claude search and reference their past chats, in the organization that the event names. The optional `current_value` and `previous_value` are boolean or null. A missing or null value means the user has no on or off stored for that organization, so a default applies. The feature can stay unavailable there regardless.